**Decision guide: what to give the private-equity `portfolio` command**

The `portfolio` slash command belongs to the private-equity vertical plugin in Anthropic's anthropics/financial-services repository on GitHub. Its job, in the words of its description, is to "Review portfolio company performance". The input it expects is hinted as "[company name or path to financial package]", which leaves three ways to start.

*You have the company's financial package as a file.* Pass the path as the argument. The command instructs Claude to use a file when one is provided.

*You want to identify the company by name.* Pass the name. A supplied company name is treated the same way as a supplied file: Claude is told to use it.

*You have neither ready.* Run the command with no argument. In that case the instructions have Claude ask you for two things, the portfolio company and its financial data.

The task is the same on all three paths. Claude is told to load a skill called `portfolio-monitoring` and analyze how the company is performing against plan. The analysis covers three named areas: KPIs (key performance indicators), variances and red flags.

Whichever path you choose, the repository's README places the checking on you. It says that every output is staged for human sign-off, that the agents do not make investment recommendations or execute transactions, and that you are responsible for verifying outputs and for compliance with the laws and regulations that apply to your firm. The command's definition is in `plugins/vertical-plugins/private-equity/commands/portfolio.md`.